Implementation depends on a design, and a design depends on understanding the code, so those steps cannot all run at once as independent subtasks. Anthropic's Python orchestration mode example for the Claude API (`claude-opus-5-6`) covers this in its `Workflow` tool description: make one workflow call each for understand, design, implement and review, reading results in between. The name for that is multiphase sequencing. Where the list of work is still to be discovered, the description suggests scouting inline and then fanning out across the list, the hybrid it calls a useful default.